Gaps in a resumed Claude Code session can trace back to a period when the transcript couldn't be written to disk. Anything sent during that period might not be there on resume, even after the problem is fixed. Releases older than v2.1.217 gave no notice, so users found out only when `--resume` came back without their latest messages. Newer releases display `Transcript writes are failing`, which goes away by itself once a write succeeds.